A paralegal reviewing a colleague's draft in Claude Docs avoids the mouse because of a wrist injury. He has been typing bracketed remarks straight into the paragraphs, which someone must later clean out.

Claude Docs comments can be added wholly by keyboard:

1. Select the text to comment on.
2. Press Cmd+Option+M (Ctrl+Alt+M on Windows). The "Add a comment" box opens with focus in it, ready for typing.
3. Type the comment. Shift+Return starts a new line, and @ mentions someone.
4. Press Return to post. Focus then moves to the new comment.

Because Return posts the comment, a remark with several lines needs Shift+Return between them. If he changes his mind, Escape in the box discards the draft and puts him back in the text with his selection kept.